**Moving our self-hosted sandbox setup from the Claude API to Claude Platform on AWS. I'm planning to copy `ANTHROPIC_ENVIRONMENT_KEY` and our API key across unchanged. Fine?**

Neither credential carries over. For Claude Managed Agents self-hosted sandboxes (beta) on a cloud platform, the environment worker authenticates with that platform's credentials. Environment keys generated in the Claude Console, which authenticate a worker to its queue on the Claude API, don't work there.

The same switch applies to the calls you make from your own machine, such as creating sessions and reading queue stats. They use the platform's credentials instead of a Claude API key.

This rule covers both Claude Platform on AWS and Claude Models on Google Cloud (Anthropic managed), so a move to Google Cloud would require replacing both credentials too.